"Legacy" appeared next to an API that a meal-kit company's budget-alert bot depends on, and the on-call developer wondered whether the bot was about to break. The bot reads the `cost_report` endpoint of the Claude Enterprise Analytics API.

The bot can keep running. On October 29, 2026, when the Usage and Cost Analytics API launched in beta, these became legacy while remaining supported:

- the Usage and Cost API
- four Claude Enterprise Analytics API endpoints: `usage_report`, `cost_report`, `user_usage_report` and `user_cost_report`

When the team chooses to move, the guide for this bot is "Migrate from the Claude Enterprise usage and cost reports". Integrations built on the Usage and Cost API follow "Migrate from the Usage and Cost API". The newer API reports cost at `/v1/organizations/analytics/cost` and was in beta, with the `analytics-usage-cost-2026-08-24` beta header.